Messages API credentials are enough for sending user profile IDs, the opaque `uprof_` values that tie a Claude API request to one end customer. Any credential able to call the Messages API qualifies, on one condition: it has to come from the organization that serves your end customers, which is the same organization where the user profiles are created.